**Before I wire up any real tracing backend, I'd like proof that the Anthropic Ruby SDK is producing OpenTelemetry spans at all. Can it just print them out while I poke around locally?**

Yes. A span is the record of one traced operation, and OpenTelemetry can print each one to the console. Inside `OpenTelemetry::SDK.configure`, call `config.add_span_processor` with a `SimpleSpanProcessor` that wraps a `ConsoleSpanExporter`:

```ruby
require "anthropic"
require "opentelemetry/sdk"

OpenTelemetry::SDK.configure do |config|
  config.add_span_processor(
    OpenTelemetry::SDK::Trace::Export::SimpleSpanProcessor.new(
      OpenTelemetry::SDK::Trace::Export::ConsoleSpanExporter.new
    )
  )
end

client = Anthropic::Client.new
```

Both classes live under `OpenTelemetry::SDK::Trace::Export`, and the exporter instance is the argument to the processor's constructor. This block also registers the tracer provider, so run it before the first Claude API call whose span you want to see.